**Empty thinking blocks: two mistakes, two outcomes**

A `thinking` block from the Claude API can have an empty `thinking` field, and serializers mishandle it in two ways. Sending the block without that empty field gets a 400. Skipping the whole block breaks preserved thinking's chain check. The same chain failure follows from dropping unrecognized block types, from filtering content on `type == "thinking"`, and from a custom stream parser that fails to keep the `signature_delta`. In those chain-check cases the kind reported is `predecessor_missing` or `predecessor_reordered`.